**Q: How do I keep people from flipping Claude Desktop between our company's inference setup and a normal claude.ai login?**

Set the `deploymentMode` key in the managed source, meaning your MDM profile, registry policy or Linux managed file. The app has two modes. Claude Desktop on 3P (third-party inference) runs on the inference provider or bootstrap server named in your organization's configuration, while in standard Claude Desktop users sign in to claude.ai. The key accepts three values: `3p` for your managed connection, `1p` for standard Claude Desktop, and `any`, which is the same as leaving the key unset. With `3p`, the same managed source must also set a connection, or the app opens standard Claude Desktop. `deploymentMode` requires Claude Desktop 4.16336.0 or later.